The Beehiiv plugin in the Claude marketplace lists six items under "What's included": audit-website, automation-dropoff, brand-newsletter, build-segment, design-website and draft-post. Two of them, audit-website and design-website, work on a beehiiv website. The other four deal with an automation's drop-off points (automation-dropoff), post themes and the footer (brand-newsletter), subscriber segments (build-segment) and new post drafts (draft-post). The plugin as a whole covers the beehiiv newsletter, podcast and community platform.